The result terminology of async tools on the Claude Messages API rests on two questions. When was the result sent? A first result sits in the `user` message right after the call, and a late result is any later one for that call. Does the result end the call? A running result, meaning a `tool_result` block with `status: "running"`, does not, while a final result, meaning any other `tool_result` block, does. Async tools are stable and offered on select models such as Claude Opus 5.